The output checklist of "Native Video SDK Multi-Platform Delivery", a use-case guide in the partner-built Zoom plugin for Claude, names four deliverables:

- Shared auth/token contract spec
- Platform-specific session lifecycle docs
- Upgrade runbook with rollback plan
- Known incompatibility matrix

The checklist closes a guide whose goal is one Zoom Video SDK product experience across Android, iOS, macOS, and Unity, with token auth, session behavior, and upgrade policies kept aligned.